Picture two agent sessions on your own infrastructure, one that should run under tight resource limits and another that should get different network controls, each with its own filesystem. Self-hosted Claude Managed Agents, a beta feature, can serve this with a deployment pattern that starts a fresh sandbox for every session, since filesystem, limits, and network controls can then belong to that one sandbox. The pattern is called sandbox-per-session.